**A label too vague to trigger anything**

Owen, a recruiter, wrote detailed instructions for job postings and summarized them as "Helps with HR stuff." When he asks Claude to draft a job ad, the instructions often go unused.

The place to look is the `description` of his custom skill. A custom skill is a folder with a `SKILL.md` file, whose frontmatter names and describes the skill and whose body holds the instructions. Claude reads the description before deciding to load the skill, so the description should be specific. It should say when the skill applies and include the words that a request for the task would use:

```yaml
name: job-postings
description: Use when writing or editing a job posting, job ad, or role description in the company format.
```

The Agent Skills site covers the topic further at agentskills.io/skill-creation/optimizing-descriptions.